**Two engineers plan a nightly job: Batch API or Claude Managed Agents?**

**Priya:** We have thousands of support tickets to summarize overnight. Nobody reads the results until morning. I thought we could run them in Claude Managed Agents and take the batch discount.

**Tomás:** Those two don't combine. A Managed Agents session is stateful and interactive, and it has no batch mode, so the Batch API discount never applies to it.

**Priya:** Then the summaries should go through the Batch API instead.

**Tomás:** Yes. It suits tasks that aren't time-sensitive. The long instructions we repeat with each ticket are a candidate for prompt caching, which reduces the cost of repeated context. We should also track token consumption so we can see where else to trim.

**Priya:** The follow-up analysis is different. An analyst chats with the agent while it runs code against the summaries.

**Tomás:** That part fits Managed Agents. At Anthropic's rates we pay for tokens plus $0.08 USD per session-hour while the session is `running`.

**Priya:** Plus container hours for code execution?

**Tomás:** No. Session runtime replaces container-hour billing there, so we aren't charged for both.

**Priya:** Which model do we pick? My instinct is the cheapest.

**Tomás:** Begin with Claude Opus 5.6, the starting point for most workloads. Once it works, try a lower effort level, or move to a lower-cost model such as Claude Sonnet 5.6 or Claude Haiku 5.5.

**Priya:** And we keep whichever has the lowest token price?

**Tomás:** We keep whichever wins when we compare cost per completed task. I'll log that figure for each configuration we test.